`ANTHROPIC_API_KEY` is the environment variable from which the Anthropic TypeScript SDK takes its Claude API key by default. Because `apiKey: process.env["ANTHROPIC_API_KEY"]` is the default, the option can be omitted:

```typescript
const client = new Anthropic();
```

One kind of key needs more. If it is a personal or service account key scoped to the organization, set the workspace ID in the `anthropic-workspace-id` request header. The SDK offers a per-request option for selecting the workspace.